**Briefing: DXC on Regulatory Change, Capacity and Autonomy in Insurance**

*Subject.* DXC Technology runs core systems for insurers and uses Claude inside Assure, its orchestration platform. This briefing covers what Anthropic's DXC customer story reports about regulatory change and where Bill Pieroni, DXC's Global AI, Strategy & Growth Executive, wants the industry to go.

*What has changed.* Embedding a new regulatory rule has historically taken the insurance industry 12 to 18 months. As DXC uses it, Claude (the story gives no model version) ingests complex legislation in seconds to minutes. In Pieroni's words, "stuff that took months now is days."

*Why it matters for staffing.* The story treats speed of this kind as capacity. Insurance faces a talent crisis, and Pieroni argues that carriers "should be clamoring to increase capacity and competency of their workers."

*How Pieroni measures the future.* His yardstick is autonomy. "Right now in the insurance industry, about 1% of decisions are autonomous," he said. "I'm talking no one touches, no one thinks about it. My vision is that it goes to 50%." Reaching that level would mean a fifty-fold jump in a business that makes millions of judgment calls per carrier.

*The end state he describes.* Pieroni envisions friction disappearing where it originates. Regulation itself would become "living code" that updates itself as the rules change.

*Status of the claims.* The move from months to days is an outcome that DXC reports. The 1% figure is Pieroni's estimate, while 50% autonomy and self-updating regulation are his vision.